Two calls lack a final answer at the moment a background job completes while Claude is waiting: the original custom tool call and the `wait` call. An application using async tools on the Messages API (Claude Opus 4.8 or newer) settles both in one `user` message. The wait call gets a brief acknowledgment:

```json
{ "type": "tool_result", "tool_use_id": "toolu_02", "content": "A result arrived." }
```

The original call gets its outcome:

```json
{ "type": "tool_result", "tool_use_id": "toolu_01", "content": "227 passed, 1 failed: test_login" }
```

These two `tool_result` blocks, the wait call's result and the slow call's final result, go together in that message's `content` array.